**Review Checklist: Are Risk and Data Collection Justified in a Draft Protocol?**

A reviewer can put these questions to a draft written from `FDA-Clinical-Protocol-Template.md`, the NIH/FDA Phase 2 and 3 template in the clinical-trial-protocol skill of Anthropic's anthropics/healthcare repository. Each one restates something the template asks for.

**Section 2.3.1, Known Potential Risks**
- Does the draft describe every risk to participants that the Principal Investigator foresees, whether physical, psychological, social, legal, economic or of any other type?
- Are immediate risks and long-range risks both addressed?
- Where a risk is related to a procedure proposed in the protocol, does the draft name the alternative procedures considered and say why they are not included?

**Section 2.3.3, Assessment of Potential Risks and Benefits**
- Is there a rationale for why participants must be exposed to the risks?
- Does the draft summarize the ways in which the study design minimized those risks?
- Does it include a justification that sets the risks of taking part against the value of the information the study will produce?

**Section 3, Objectives and Endpoints**
- Does each data point support an objective or serve a regulatory purpose? The template expects the amount of data needed for the objectives to be considered carefully and prospectively.
- Is each endpoint, meaning each measurement or observation of the study intervention's effect, defined briefly yet precisely? The template's examples are specific laboratory tests, clinical assessments of disease status, assessments of psychological characteristics, patient-reported outcomes, behaviors and health outcomes.
- Does each definition list the visits or time points when data are recorded or samples obtained?
- If endpoints will be adjudicated, is the method described?